**Q: I'm new to the Box connector for Claude. How do I point Claude at particular documents, and can I ask about several at once?**

The Box connector, which links Claude to enterprise content stored in Box, gives you a few ways in. You can search for files, and you can bring specific ones into the conversation as context, either by selecting them or by @-mentioning them. As for the second part of your question, you aren't limited to one file: the connector lets you ask questions across documents with Box AI.